AI policy consistency, Section 7 of the aia-generation skill's default AI impact assessment template, is a table that rates each of the company's AI policy commitments 🟢, 🟡, 🟠 or 🔴. Any item rated 🟡 or worse requires either a policy update before deployment or a change to the design. In the template's words, "One of them has to change — not both flagged and left open." The skill is in the ai-governance-legal plugin of the anthropics/claude-for-legal repository.